The Kiteworks MCP Server, a plugin in the Claude marketplace, enables Large Language Model (LLM) applications to interact with a Kiteworks instance through the Model Context Protocol (MCP). According to its listing, AI assistants connected this way can manage three kinds of things within the Kiteworks environment: files, folders, and user information. The listing adds that the server does this "while maintaining enterprise-grade security."